**Q: We set `disableSideloadFlags` in our managed settings for Claude Code. Some developers work in Xcode, which starts Claude Code with an MCP server. Do we have to unset the flag for that to work?**

No, you can leave `disableSideloadFlags` set. Claude Code 2.1.359, released January 5, 2027, added a managed setting named `allowedMcpConfigFlagServers` for this case. It lets an app such as Xcode start Claude Code with an MCP server that an admin has listed, even when `disableSideloadFlags` is set.

The allowance is for admin-listed servers, so add the server that Xcode needs to `allowedMcpConfigFlagServers`. Because it is a managed setting, it belongs with your organization's managed configuration. Confirm with `claude --version` that developer machines run 2.1.359 or later.